A script kept inside the project can be written to silently, which is risky when that script later runs with nobody watching. Report builders in a Claude app eval are such scripts: the user approves once, and the builder then executes each round on that standing approval. A location outside the project keeps a permission prompt in front of any write. For that reason the Claude API skill runs `build-report.mjs` and `build-report-lite.mjs` solely from its own skill directory.